`analyze_multiome`, the pipeline function in the MultiVI reference of the bio-research plugin's scvi-tools skill, preprocesses RNA data in four moves. It filters genes with `min_cells=3`, stores the counts in `layers["counts"]`, selects highly variable genes (HVGs), and subsets the AnnData object to those genes. The number of HVGs comes from `n_top_genes`, which defaults to 4,000.

```python
sc.pp.filter_genes(adata_rna, min_cells=3)
adata_rna.layers["counts"] = adata_rna.X.copy()
# ... highly variable gene selection ...
adata_rna = adata_rna[:, adata_rna.var['highly_variable']].copy()
```